**Marking gaps, estimates and references in a competitive deck**

Each number on a slide is tied to its origin by a citation written as "[Company] [Document] ([Date])". An estimated value is marked with the flag "[E]". Where no figure is available, the deck prints "N/A" or "-", because leaving the spot blank is never permitted. These conventions are among the data comparability standards of `competitive-analysis`, the skill for building competitive landscape decks in Anthropic's GitHub repository anthropics/financial-services.